**Q: I assumed the cleanest fix for missing refresh tokens was to have every MCP server return `offline_access` in its 401 response. Why wasn't that made mandatory?**

That option was considered and turned down. SEP-2207, the Model Context Protocol (MCP) refresh token proposal created 2026-02-04 (status Final), rejected mandating `offline_access` in resource responses because it misrepresents what the resource requires and creates an anti-pattern. The `offline_access` scope expresses a client's wish for long-lived access, which is a matter between the client and the Authorization Server. A resource never requires a refresh token. The proposal goes the opposite way: MCP servers SHOULD NOT put `offline_access` in the `scope` parameter of `WWW-Authenticate` headers or in `scopes_supported` of their Protected Resource Metadata. The SEP is kept as a historical record, so confirm against the current MCP specification.